**`session.start` as the place to start timers in a Claude Code mod**

`session.start` is the hook from which a Claude Code mod starts timers for background work. A hook is a function that handles a single event, and its own execution time is subject to a limit, so it can't host a job that lasts beyond that event. A timer can. Recurring jobs, such as looking something up every minute, are therefore set up in `session.start` and left to run on the timer.

```javascript
on('session.start', async ($, e, next) => {
  $.clock.every(60_000, fn)
  return next(e)
})
```

`fn` is your own callback.